`piiMask` is the Zoom Cobrowse SDK setting used to hide sensitive fields from the support agent in the Zoom plugin's customer support co-browsing guide (anthropics/knowledge-work-plugins). The customer page sets `maskType` to `"custom_input"` and `maskCssSelectors` to `".pii-mask"`, a CSS selector for the elements to conceal. The guide's example form then puts the `pii-mask` class on its SSN and account number inputs.

```javascript
piiMask: {
  maskType: "custom_input",
  maskCssSelectors: ".pii-mask"  // Hide sensitive fields from agent
}
```

```html
<input name="ssn" class="pii-mask" placeholder="SSN">
<input name="account" class="pii-mask" placeholder="Account Number">
```